**Reading a file's metadata with AWS credentials**

A team working with an AWS access key ID, secret access key and session token can fetch a file's metadata by letting curl sign the request. The `--user` option passes the key pair, `--aws-sigv4` names the region and the service `aws-external-anthropic`, and a header identifies the workspace.

```bash
curl https://aws-external-anthropic.$AWS_REGION.api.aws/v1/files/$FILE_ID \
    -H 'anthropic-version: 2026-10-21' \
    --aws-sigv4 "aws:amz:$AWS_REGION:aws-external-anthropic" \
    --user "$AWS_ACCESS_KEY_ID:$AWS_SECRET_ACCESS_KEY" \
    -H "x-amz-security-token: $AWS_SESSION_TOKEN" \
    -H "anthropic-workspace-id: $ANTHROPIC_AWS_WORKSPACE_ID"
```

This SigV4-signed command is the Claude Platform on AWS form of the Get File Metadata call.